Setting Claude Code's auto-compact environment variable too low, as in `CLAUDE_CODE_AUTO_COMPACT_WINDOW=200`, leaves the session on the smaller of 100,000 tokens and the model's context window. Claude Code flags this with a warning that includes `reads as <N> tokens, so Claude Code treats it as the 100k minimum`. Raising the value to `100000` or above fixes it, for example `200000`. On v2.1.304 or later, `200k` expresses the intended 200 thousand.